**Adaptive thinking: `thinking: { type: "adaptive" }`**

Adaptive thinking is the recommended form of extended thinking in the Claude API for Fable 5/5.1/5.2, Mythos 5/5.1/5.2, Opus 4.6 and later, and Sonnet 4.6 and later. On these models it takes the place of a `budget_tokens` thinking budget, so the request carries no token number for thinking. A TypeScript SDK call sets it like this:

```typescript
const response = await client.messages.create({
  model: "claude-opus-5-6",
  max_tokens: 16000,
  thinking: { type: "adaptive" },
  messages: [{ role: "user", content: "What is 27 * 453?" }],
});
```